Two conditions together force a new sign-in for Claude for Outlook on an `anthropic`-format LLM gateway: no Claude models can appear in `GET /v1/models`, and the gateway can't serve the ID shown on the `model` line of the copied error details. IT first confirms that a supported model is served under its exact Anthropic ID, for example Claude Opus 5 as `claude-opus-5`, since sign-in won't test it and only a failed message reveals a mistake. After a warning that logout deletes saved conversations and writing style, the user logs out, signs in, and types the ID on the "Enter model name" screen.